**Q: We deployed our beta MCP tunnel from plain manifests with `kubectl apply`. How does removal work for us?**

Use the same Kubernetes stop commands as a Helm install of a Claude Enterprise tunnel marked "This is a beta tunnel," but drop `helm uninstall` and the `&&` before it:

```bash
kubectl -n mcp-tunnel scale deployment/mcp-tunnel --replicas=0
kubectl -n mcp-tunnel wait --for=delete pod --timeout=330s \
  -l app.kubernetes.io/instance=mcp-tunnel,app.kubernetes.io/component=gateway
```

After the pods are gone, finish the removal by deleting the resources in that install's manifests from the cluster. Do this for each install of the old tunnel under its own name, which is `mcp-tunnel` by default. Keep `mcp-tunnel-3` out of these commands, because that name refers to the replacement install.